**Adding outside tools without the command line**

Tomás is a designer who builds prototypes with Claude Code in VS Code. A colleague sent him setup steps for giving Claude extra tools, but every step was a terminal command, and Tomás assumed he was shut out unless he changed how he works.

The extra tools come from MCP servers. MCP, the Model Context Protocol, lets Claude Code use tools outside its built-in set, such as controlling a web browser. The Claude Code CLI is one place to add an MCP server, using the `claude mcp add` command his colleague sent. It is not the only place. Servers can also be added from other Claude Code surfaces, including the desktop app, VS Code and the web. Tomás can therefore add the server from VS Code, and a teammate who prefers the desktop app can add one there.